**Q: Why does Claude Mythos 5.2 reason before even my simplest questions? I thought "adaptive" meant it only thinks on hard stuff.**

Check your effort level. Adaptive thinking lets Claude determine how much reasoning each request needs, and two things push that amount up: a higher effort level and a more complex query. Claude can answer an easier query directly, but how often it does so varies by model. At `high` effort and above, Claude Mythos 5.2 and Claude Fable 5.2 think before almost every reply. If you're running at `high` or above, near-constant thinking is therefore the expected behavior for Claude Mythos 5.2, even with adaptive thinking on and easy prompts.